Why would correcting a channel ID make a plan fail? A developer at a car-rental company imported the fleet-cleaning Slack channel into Terraform, noticed that he had picked the wrong one, and edited the IDs. He never configured any safeguard, yet Terraform won't proceed.

The safeguard is the `deletion_protection` argument of the Claude Tag resource `anthropic_beta_claude_tag_slack_channel`. It is on by default, and imported channels get it as well. Three actions destroy the channel resource:

- Running `terraform destroy`
- Deleting the resource block
- Changing the `slack` argument

The plan for any of them fails while the argument is `true`. His edit counts because a new `slack` value replaces the resource and irreversibly removes the old channel from Claude Tag. To leave the wrongly imported channel intact, he can run `terraform state rm`, which protection doesn't stop. The Claude Tag API is in beta, for Claude Enterprise organizations only.